`group_id` is the path parameter of the Claude API's List Compliance Group Members endpoint, `GET /v1/compliance/groups/{group_id}/members`. Its type is string, and it holds the tagged ID of the group whose members should be returned. An example value is `rbac_group_abc123`, which produces the path `/v1/compliance/groups/rbac_group_abc123/members`. The value goes into the URL path itself rather than into the query string.